A marketing agency caps each campaign agent's spending, and one job finished slightly above its cap. On another job, the developer forgot the cap and wants to attach one midway.

Both sessions are Claude Managed Agents sessions created with async tools, so scripts and calls can be in flight while the agent works. On reaching the session's `budget`, new calls don't run. Open scripts and their open calls can continue, though, and a waiting call that the agency allows still runs. The list cost can therefore pass the cap.

The second request can't be met. A `budget` has to be set when the session is created, because it can't be added later, so it belongs in the same create request that turns async tools on. Its amount is in cents: "500" means $5.